The plugin-dev agent triggering guide handles phrasing variation, meaning one intent that users word in several ways, inside a single scenario. It recommends mentioning the variation in prose, with an example such as "any phrasing — 'ready to ship', 'looks done'", rather than writing several near-duplicate scenarios in a Claude Code plugin agent's "When to invoke" section.